An administrator who delivers plugin keys such as `enabledPlugins` only through an MDM policy or a `managed-settings.json` file won't see them applied in Claude Code cloud sessions that run in an Anthropic-hosted environment. Both mechanisms remain on the user's machine and never arrive in that session. One managed delivery mechanism does arrive, and the cloud session holds off installing plugins until it has: server-managed settings.